Reggie supports a data team whose Claude Code sessions connect to several MCP servers. He wants to know whether a new plugin could act on its own: use those servers, spend an analyst's usage, or speak as the analyst.

The plugin is a mod, code that runs inside Claude Code, so he runs `claude plugin validate` on its directory and looks for five entries in the `calls:` lines.

* `$.mcp.call` calls a tool on a connected MCP server, and no permission prompt appears.
* `$.agent.spawn` starts a subagent by running the `Agent` tool.
* `$.model.complete` makes model calls on the user's plan or API key.
* `$.prompt.submit` submits a prompt and can send it as the user's own words.
* `$.session.send` sends a message that the Claude of another session, subagent, or teammate reads.

On Claude Code v2.1.323 or later, long lists continue on further `calls:` lines, so Reggie reads them all.